**Q: We registered our customer's KMS key, and I'd like to try it on their workspace and take it off if it's a hassle. How do I hook it up?**

Set `external_key_id` to the registered key in the Admin API create-workspace request for the customer-linked Enterprise Frontier Safeguards (EFS) workspace on Claude Platform. Java calls the field `externalKeyId`, PHP calls it `externalKeyID`, and C# and Go call it `ExternalKeyID`. It's set only when a customer key was registered.

A trial run isn't possible, though, because attaching a key is permanent. You can't delete Anthropic's record of the key even after archiving the workspace and deleting the user profile. Anthropic also doesn't check who owns a key, so confirm beforehand that the cloud account, project or tenant belongs to your customer.